Overnight, a wholesale grocer's system must categorize incoming orders so that packing can start at dawn. Olivia, the engineer responsible, prototyped a version in which Claude gets a handful of tools and chooses its own steps. The demo impressed everyone, but some runs ended without the job being finished properly.

Her prototype is an agent, and this symptom is a recognized downside: agents built with Claude have a lower successful task completion rate than workflows. A workflow is a predefined series of calls to Claude for a known problem, and it executes more predictably and reliably. Because order categorization follows steps that Olivia can lay out ahead of time, she rebuilds it as a workflow with one call for reading the order, one for assigning categories and one for formatting the packing list.